Cross-model testing of an Agent Skill means trying it with real usage on each Claude model it is planned for. The reason is that a Skill is an addition to a model, so its effectiveness depends on the model underneath. If the plan includes several models, for instance Claude Haiku, Claude Sonnet and Claude Opus, the author should aim for instructions that work well with all of them and should run the Skill on each one.